Nayid Orozco of Prosper Global named two things that would have disqualified a model from use in CARM, the organization's Community Accountability Reporting Mechanism. One was any ambiguity on data use. The other was any sign that the model would confidently invent things on sensitive content. To evaluate Claude, he said, the team ran real cases through it and checked the output instead of taking it on trust.